To build a dashboard of an Anthropic organization's usage and spending, first decide between SDK calls and raw HTTP. Staying inside an SDK leads to the Usage and Cost Analytics API, reached through `.analytics.usage` and `.analytics.cost` on `client.beta.organization`, whether the organization is Console or Claude Enterprise. The Admin API's legacy reports, `GET /v1/organizations/cost_report` and `GET /v1/organizations/usage_report/messages`, remain supported, but no SDK includes them, so using them means writing the HTTP requests directly.